Inference hooks depend on an AI security server, an HTTPS service that a Claude Enterprise organization or its security vendor operates. Anthropic needs that endpoint because it is the one placing the calls, asking for an allow or deny verdict before inference. The Compliance API reverses the arrangement: the organization's own code sends requests to Anthropic's API to retrieve data for audit and export.